**Doing a security pass on a Claude memory tool handler that a colleague built from the Ruby sample. What should I look for?**

Check path validation first. A handler for Claude's memory tool must refuse any path that falls outside `/memories`, which is the protection against path traversal. The in-memory store in Anthropic's Ruby example leaves that check out, and so do the Go and PHP ones, because they are demonstrations kept self-contained. Unless your colleague added validation, it is missing.

Then confirm two more things before production. The demonstration store should have been swapped for your own storage, and every memory command should be implemented, since your client-side code is what executes the file operations that Claude requests.